Anthropic's "Building Effective AI Agents" guide addresses domain expertise through Skills, which give an agent specialized expertise in a domain. For a single domain with established workflows, it recommends one agent with specialized Skills, because Skills provide deep expertise without the complexity of multi-agent coordination. For multiple distinct domains that must coordinate, for example legal review working with financial analysis, it recommends a multi-agent system in which each agent has appropriate Skills.